**Building typed wrappers in Go for Claude Tag. What's required and what's optional around settings?**

It depends on the operation and the direction. In the Claude Tag API, a beta for Claude Enterprise organizations only, Update Slack Channel and Update Slack Workspace both require the `settings` object, which Go and C# spell `Settings`. Set Up Slack Channel accepts the object without requiring it.

Inside the object, every one of the six settings is optional in a request: `Enabled`, `Instructions`, `Model`, `EnvironmentID`, `GuestPolicy` and `ReplyMode` in Go. Responses are the reverse and always hold all six. Make sure your request types can tell an omitted setting from a `null` one, since omitting leaves the value unchanged and `null` generally clears it.